# Troubleshooting offline deployments of Claude Desktop on 3P

These symptoms come up when Claude Desktop on third-party (3P) is installed with the offline installer.

**A download script gets HTTP 403.** Requests from scripts to `claude.ai` can be refused this way. Change the host to `api.anthropic.com`, for example `https://api.anthropic.com/api/desktop/darwin/arm64/offline/latest/redirect`.

**The download returns HTTP 404.** The offline installer for the version that the URL currently serves isn't available yet, and the URL doesn't substitute an older one. This can occur right after a new version number shows up in the redirect's `Location` header. Hold on to the installer you downloaded last and try again later. Linux (beta) is a special case: a version might have no offline installer at all, and downloads resume with the next version.

**The app still sends model catalog requests to `downloads.claude.ai`.** The catalog fetch continues until you set `modelCatalogEnabled` to `false` or aim `modelCatalogUrl` at an internal mirror.

**Web Fetch fails in Code sessions.** Web Fetch checks each domain against Anthropic's blocklist and fails when `api.anthropic.com` is unreachable. Setting `skipWebFetchPreflight` to `true` lets it fetch pages, with that check skipped.

**Windows reports `0x80073CFB` ("The provided package is already installed").** The installed package has the same `Version` as the offline one. `Add-AppxProvisionedPackage` alone fails in that case and also removes the standard package's provisioning. Matching versions have their own replacement procedure.

**`Install-Claude.ps1` exits with code 0, yet nothing changed.** With matching versions and a provisioned package, Anthropic's script prints "Nothing to do." and keeps the standard package, so the exit code doesn't confirm a switch.